Whether a participant finished the interview, and what their answers said, are the two things a host learns from each result. The answers appear as a summary measured against fields that the host selected. Results are reported per participant and can be requested whenever the host wants them. This reporting is part of Tracy AI Interviewer, the AI interviewer that Qode lists in the Claude marketplace.